**Q: I teach eighth-grade science, and a colleague told me Claude for Education is the version for teachers. Should I sign up for that one?**

Your colleague has the two products mixed up. Claude for Education is aimed at universities, where Admins, Owners, and Primary Owners set up and manage an account for the institution's students, faculty, and other users. K-12 educators have their own product, Claude for Teachers, which is built for them. As an eighth-grade teacher, Claude for Teachers is the one to choose, and you can get started at claude.com/solutions/teachers.